A Plugin manifest that declares its `version` as `"v1.4.0"` comes back from the Claude Plugins API as `"1.4.0"`, while one declaring `"latest"` comes back as `null`. The difference lies in display normalization: a single leading `v` or `V` is removed, and what remains must begin with a digit, span 1 to 64 characters, and contain nothing but ASCII letters, digits, `.`, `+` and `-`. Claude Enterprise organizations see the outcome in the plugin version field `manifest_version`:

```json
"manifest_version": "1.4.0"
```